A release manager at a logistics software firm notices that her team's automated checks now queue for longer every week, ever since the developers started using coding agents. She wants to read how a company further down that road coped. One account is Sachin Malhotra's article, published by Anthropic on September 14, 2026, titled "Agentic coding is straining CI. Here's how we scaled test impact analysis at Anthropic." CI (continuous integration) is the system that runs tests on code changes. Malhotra reports that Anthropic's CI job volume grew 25x over six months. Its test selection service, which decides which tests run on each change, was patched three times before the team found a sustainable solution by redesigning the architecture. The article walks through each patch and the redesign that followed.